Will calls to the internal recipe-costing server get sent out through the company's web gateway by mistake? A catering company's developer fears so, and he is compiling a list of internal hostnames to exempt before he deploys a Claude Enterprise MCP tunnel, the Docker Compose stack that links his MCP servers to claude.ai.

He can drop the list. The gateway is a forward proxy, and in an MCP tunnel stack only the connections to Anthropic use it. The stack therefore needs no `NO_PROXY` variable. He sets `HTTPS_PROXY` to the forward proxy's `http://` address for the `tunnel-client` and `setup` services, and he leaves `HTTP_PROXY` unset.

His gateway normally demands a login as well. When a forward proxy requires credentials, the preferred arrangement is a rule that lets the tunnel stack through without them, so he asks the network administrators for such a rule.